# How to tune effort for lower latency on the Claude API

Effort sets how thorough the model is, which in tokens means how much it spends on thinking, text and tool calls. With adaptive thinking, the model decides how much to think and effort steers that decision. A lower setting gives up some capability in exchange for fewer tokens and calls. That shortens time to last token (the wait for the full response) while output tokens per second stay about the same.

1. **Find the model's default.** Effort levels and defaults vary by model and generation. For Opus 5.5 the default is medium.
2. **Run your eval at that default** and record accuracy along with median (p50) and 90th-percentile (p90) latency.
3. **Step down** until the eval shows accuracy slipping. In the Claude Cookbook's eval of November 2, 2026, moving Opus 5.5 from medium to low reduced p50 by a significant 13% (6.2s to 5.3s), with no significant change in p90 or accuracy.
4. **Raise effort only when the gain justifies the wait.** In the same eval, high effort added 7% to p50 and 12% to p90, both significant, and accuracy did not change significantly.
5. **Vary effort within a conversation if difficulty varies.** On the 5.5 models, append a system message with empty content, sent with the beta `mid-conversation-output-config-2026-07-01`:

```json
{"role": "system", "content": [], "output_config": {"effort": "high"}}
```

This message preserves the prompt cache, whereas editing the top-level `output_config.effort` invalidates cached messages. It works on all 5.5 models with adaptive thinking, but not with Haiku 5.5's thinking off or Sonnet 5.5's `between_tools`.